What exactly comes out of the loop? The author of a stargazing planner wondered this after turning on live output and finding that the loop variable was no longer a finished reply.

The planner uses the tool runner from the Claude API's Python SDK (`client.beta.messages.tool_runner`, under the beta namespace), which runs tool functions between Claude's turns. With `stream=True`, each pass of `for ... in runner` yields a stream covering one turn. The app reads that stream event by event for display, and then calls `get_final_message()` on it to obtain the accumulated message for the turn.

```python
runner = client.beta.messages.tool_runner(
    model="claude-opus-5-6",
    max_tokens=64000,
    tools=tools,
    messages=messages,
    stream=True,
)
for stream in runner:
    for event in stream:
        if event.type == "text":
            print(event.text, end="", flush=True)
    message = stream.get_final_message()
```

Fields such as `stop_reason` and `content` are read from `message`, once per turn.